**Design note: keeping oversight of an agent after it moves to Claude Managed Agents**

*Context.* Our build-repair agent runs on the Claude Agent SDK. A person reads its plan in plan mode, and `PreToolUse` / `PostToolUse` hooks check and log its tool calls. We are moving it to Claude Managed Agents (beta) and want to keep the same checkpoints.

*Planning.* Plan mode has a two-step replacement: one planning-only session, followed by a second session that runs the plan. Our reviewer reads the plan between them.

*Custom tools.* These are tools that we declare on the agent and run in our own process. Our client receives every `agent.custom_tool_use` event before it responds, so the checks from the old hooks move into that handler.

*Built-in tools.* These run inside the session sandbox, and a per-tool `permission_policy` decides whether we see a call first.

| Policy | Effect on review |
| --- | --- |
| `always_ask` | We review every call and answer with a `user.tool_confirmation` event. |
| `auto` | The server evaluates each call. A call that it evaluates as safe runs without reaching our client. |

We chose `always_ask`, because the hooks examined every call.

*Cutover order.*

1. Create an environment with the required networking and runtimes.
2. Move the system prompt and tool selection into an agent definition.
3. Swap the loop for a session and its event stream.
4. Upload the local files that the agent reads through the Files API, and mount them as `resources`.
5. Run the custom tool handlers in the event loop, responding to `agent.custom_tool_use` events.
6. Run a test session, and only then direct production traffic to the new flow.

Teams on Amazon Bedrock should read Claude Managed Agents for Amazon Bedrock first, because parts of this process don't apply there as written.